**We don't have Gusto. I take it plan-payroll can still get me through a pay run?**

It can. A missing payroll connector is not a blocker for the plan-payroll skill in Anthropic's Small Business plugin, because the validated run sheet, which the owner keys in by hand, is a designed path. Before concluding that there is no payroll source, though, Claude is told to check for QuickBooks Payroll, since a business on QuickBooks often has it without having Gusto. If QuickBooks Payroll is connected, it supplies reads but has no run-staging write, so the chain still ends on the validated run sheet. With neither system, the run sheet for manual entry counts as a complete outcome.